"Take the summer interns off the pricing team, but leave their accounts alone." That ticket reaches the developer of a hotel chain's access-request portal, which manages the chain's Claude Enterprise organization. The Admin API has a call that removes one member from one group:

```
DELETE /v1/organizations/rbac_groups/{rbac_group_id}/members/{user_id}
```

The portal sends it once per intern, using an Enterprise Admin API key with the `write:rbac_groups` scope.

One check comes first. A group with `source_type: "scim"` was provisioned by the company's identity provider, which owns its membership. The Admin API cannot change who belongs to such a group. If the pricing team is a `scim` group, the portal should route the ticket to whoever runs the identity provider, and the interns are removed from the group there.